Archived memory stores do not appear when the Anthropic Terraform provider lists stores with its default settings. A configuration that needs them in the results has to opt in by switching one Boolean from its default of `false` to `true`. That switch, on the `anthropic_beta_memory_stores` data source, is the `include_archived` argument.

```hcl
data "anthropic_beta_memory_stores" "everything" {
  include_archived = true
}
```